Ingrid inherited a service that pulls live audio from her company's Zoom webinars. Its timeout logic assumes 35 seconds, and after a network drop the stream never comes back. She wonders whether the number is outdated and whether Zoom should have reconnected by itself.

The zoom-rtms skill, found in the partner-built Zoom plugin in the GitHub repository anthropics/knowledge-work-plugins, answers both questions for Zoom Realtime Media Streams (RTMS). The March 2026 protocol changes raised the media socket keep-alive timeout from 35 to 65 seconds. The signaling socket, the other of the two RTMS WebSockets, remains at around 60 seconds.

On the second question the skill is direct: "Reconnection is YOUR job". RTMS doesn't auto-reconnect. Ingrid should update her media keep-alive assumption to about 65 seconds, keep signaling at around 60, and write her own reconnection logic.